**Claude Code treats a cleanly closed stream from my gateway as a dropped connection. How come?**

The HTTP body ends normally on our side, with no socket error. Why would Claude Code act as if the connection died?

A clean close doesn't count as a finished response. Claude Code expects your LLM gateway to deliver the entire event sequence of each streaming response, in order, up to and including the final `message_delta` and `message_stop` events. If a content block has started and the body then ends before that final `message_delta`, Claude Code handles the response as a dropped connection, even though the body ended cleanly.

Check that your gateway isn't closing the stream after the last content event or filtering out the closing events, and that it preserves event order.